FORMS.md, the form-filling guide in the pdf skill of the anthropics/skills repository, covers the case where `form_structure.json` is incomplete. That file holds the labels, lines and checkboxes extracted from a non-fillable PDF. If Claude sees form fields in the PDF's page images that the file does not contain, FORMS.md instructs it to use visual analysis for those specific fields. The guide points to its Hybrid Approach for this, which combines structure-based coordinates for the detected fields with visual estimation for the missing ones.